Staged commits and read-only inspection are two capabilities that someone managing Palo Alto Networks PA-Series firewalls or Panorama with AI might look for in a plugin. Both are listed as supported features of a plugin in the Claude marketplace on claude.com that is built for those products. Its name is PanOS MCP.